**`service_accounts.workspaces.list()`**

`client.beta.organization.service_accounts.workspaces.list(service_account.id)` returns the workspace memberships of one service account in a Claude Console organization. Each entry carries `workspace_id`, `workspace_role` and an `implicit` flag that separates automatic memberships from explicit grants. The method belongs to the Admin API wrapper in the Python SDK from version 1.1.0 and, like every service account endpoint, requires the `org:admin` OAuth credential. A role granted only seconds earlier can take a moment to show up.

```python
for m in client.beta.organization.service_accounts.workspaces.list(service_account.id):
    print(m.workspace_id, m.workspace_role, "implicit" if m.implicit else "explicit")
```